**New here. How do I log in to Claude Duet for Mac, and where do I find the code it wants?**

You can sign in with Google, your email address, or your organization's single sign-on. You must be 18 or older, and macOS may ask to share your age range before you sign in.

The code belongs to the email method. Open the email you're sent and click "Sign in." The page that opens shows a six-digit code, and you type that code into Claude Duet. Look for the digits on that page, after you click the button in the email.